A build engineer, Devon, keeps a separate settings file for CI-style work and has been swapping it in by hand before starting a batch of parallel Claude Code tasks.

Opening agent view with a flag replaces the swap. Agent view (`claude agents`, in research preview) is the screen for dispatching background sessions, and `--settings <file-or-json>` overrides settings for both the view and the sessions dispatched from it. This command adds a settings override and one extra directory:

```bash
claude agents --settings ./ci-settings.json --add-dir ../shared-lib
```

`--settings` accepts a file path or an inline JSON string. A path must point to an existing file; if Devon mistypes it, Claude Code exits with a `Settings file not found` error. When he wants to limit which settings are loaded at all, `--setting-sources <sources>` loads only the named settings sources, again in agent view and in dispatched sessions.